**How an organization moves up Claude API usage tiers**

Reaching a usage threshold on the Claude API is what moves an organization into the next usage tier, and the move happens automatically. Because every tier has different spend and rate limits, the organization's limits change when it advances. This threshold-based progression is known as automatic tier advancement, and the highest tier it leads to is Tier 4.